Which part of an automated failure investigation deserves the closest review? A quality engineer with one afternoon to check a root cause report asks exactly that. In Claude for Manufacturing, a plugin from Anthropic's claude-plugins-official repository, the `root-cause-capa` skill answers in its time-alignment reference: putting records from different systems on a correct timeline is the highest-risk failure mode in the skill. The reference also ranks it, alongside shift boundaries, as the highest-risk correctness issue in the whole plugin.

Its reasoning has two parts. Getting the timeline right is most of the work in a root cause investigation. Getting it wrong produces a "spurious correlation stated confidently", which the reference considers worse than producing nothing. The engineer would therefore begin with the timeline, checking how the timestamps were reconciled before reading any conclusion that links one event to another.